**Extended thinking (deprecated)**

On the Claude API, "extended thinking" names the mode that thinking type `"enabled"` turns on. Its control is `budget_tokens`, a fixed budget for Claude's thinking. The setting is deprecated and meant for earlier models, so its place is where adaptive thinking isn't available. Code that still sets `budget_tokens` migrates by moving those requests to adaptive thinking (thinking type `"adaptive"`) and controlling thinking behavior with effort, set in `output_config.effort`.